# Decision guide: where does attaching a CMEK turn on Access Transparency?

Attaching a customer-managed encryption key (CMEK) can enable Access Transparency, the feature that writes an audit record when Anthropic personnel view your covered content. Work through the three questions below in order and stop at the first yes, because an earlier case overrides the later ones.

**Do you offer Enterprise Frontier Safeguards to your customers, as the organization that carries their traffic?** Then attaching a key does not enable Access Transparency across that organization. Enablement happens workspace by workspace. This answer applies even if you would also match the Claude Platform or Claude Enterprise question.

**Are you on Claude Platform, Claude Platform on AWS, or Claude Models on Google Cloud (Anthropic managed)?** Then the effect is limited to the workspace that you attach the key to. Suppose you have two workspaces and attach a key to one: that action enables Access Transparency there and nowhere else.

**Are you on Claude Enterprise?** Then it is enabled for your entire organization. Content in claude.ai remains outside its coverage.

Two further situations fall outside the ordered list.

*You belong to a parent organization.* A key attached in one organization has no effect on Access Transparency for the other organizations under that same parent.

*Your key is already attached.* An existing key is not evidence that Access Transparency is on; it might not be. Your Anthropic account representative can tell you its status.